A property-listing site extracts details from landlords' free-text ads with Claude Opus 5.5. To recover fields that occasionally vanish, such as the pet policy, the developer added a second call that asks again. A schema change addresses the cause.

With structured outputs on Claude Platform, which constrain output to a JSON schema, Claude Mythos Preview and models numbered 5.5 or lower can skip an optional property listed before a required one. The remedy is to mark every property as required and allow `null` where an ad might lack the value:

```json
{
  "type": "object",
  "properties": {
    "address": { "type": "string" },
    "pet_policy": { "type": ["string", "null"] }
  },
  "required": ["address", "pet_policy"],
  "additionalProperties": false
}
```

This has a cost. Each property that allows `null` counts toward the limit of 16 union-type parameters across all strict schemas in a request. Any properties the developer keeps optional should be listed after the required ones.